Lena by Extuitive, a Claude marketplace plugin for advertising on Meta, comes with suggested prompts in its listing. One covers launching: "Build a prospecting campaign with these three creatives." Another changes live ad sets: "Pause the ad sets with CPA above $40." Two concern creative: "Which hooks drove the lowest CPA in the last 30 days?" and "Find every video where the product appears in the first 3 seconds." CPA stands for cost per acquisition.